After sending a conversation history that contains Claude's earlier reasoning, an application may want to know what happened to it. On Claude models with preserved thinking, the API can drop some thinking blocks (the parts of assistant turns that carry reasoning), and it can let blocks through. The Claude API reports such blocks in the response itself. The place to look for that list is `input_transformations`.